A teacher reading Section 1 of a science lesson plan should be able to see which choices were only suggested. When the teacher has not supplied a standard (a state code or a Next Generation Science Standards Performance Expectation code like `MS-LS2-3`), a topic, an anchoring phenomenon or a unit context, Claude is to draw from Learning Commons Knowledge Graph calls and mark those selections as suggested. The rule comes from `references/science.md` in the `k12-lesson-plan-creation` skill of anthropics/k12-teacher-skills.